Keeping users safe is something Anthropic places at the center of its work on Claude. The company ties it directly to three qualities it wants its AI systems to have: reliability, interpretability, and steerability. Building systems with those three properties is how Anthropic words its mission, and Anthropic's approach to user safety is presented as a core part of that mission.